**Q: What transcription settings can a Zoom Scribe batch job take?**

They go in the `config` object of `POST /aiservices/scribe/jobs`. The Scribe API reference in the partner-built Zoom plugin lists seven subfields for Zoom AI Services Scribe batch jobs: `language`, `word_time_offsets`, `channel_separation`, `diarization`, `profanity_filter`, `output_format` and `segmentation_mode`. Compared with the common config fields listed for the synchronous `POST /aiservices/scribe/transcribe` request, six names are shared. The batch list includes `segmentation_mode`, which the synchronous list does not show, and the synchronous list includes `timestamps`, which the batch list does not show.